**Q: Quick check: the peer table in the initiating-coverage skill's report needs quartiles as well as a median, doesn't it?**

It does. Task 5 (Report Assembly) of the initiating-coverage skill, part of the equity-research plugin in Anthropic's anthropics/financial-services GitHub repository, requires the comps table (the comparable companies table) to include a statistical summary with five values: the maximum, 75th percentile, median, 25th percentile and minimum. The reference writes this as "max/75th/median/25th/min". A missing statistical summary is listed among its common pitfalls, and a comprehensive comps table with that summary is one of its success criteria.